**Q: I'm new to EFS onboarding. One client resells a Claude-based tool to their own customers, and another uses a product of ours where nobody can type a prompt. Same steps for both?**

Each falls under its own set of rules. On Claude Models on Google Cloud (Google managed), Enterprise Frontier Safeguards (EFS, in beta) treats both situations as special cases, so check the matching rules before running the standard onboarding for that end customer.

For the first client, who serves Claude to their own customers, follow Anthropic's customer eligibility rules. The second situation, where the people who use your product can't prompt the model, has separate rules written for those products. Apply those when onboarding that client.